**Exporter.dev has the Anthropic verified label, so Anthropic built it, right?**

No. The Claude marketplace listing for Exporter.dev does carry the "Anthropic verified" mark, but it credits a different maker. The line on the listing reads "Made by system operator", so system operator is the name given as the plugin's creator. The two labels are separate pieces of information on the same page: one shows that the plugin is marked as Anthropic verified, and the other shows who made it. Exporter.dev itself is the marketplace plugin that lets you search and read your Linear and Notion and see what changed.